Porting a failure report for a Claude Managed Agents deployment (beta header `managed-agents-2026-04-01`) from Python to TypeScript changes the resource name but not the filter names. Both SDKs pass `deployment_id` to `list` and can add `has_error` to get failed trigger attempts only; omitting it returns all runs. The TypeScript version reads:

```typescript
for await (const run of client.beta.deploymentRuns.list({
  deployment_id: deployment.id,
  has_error: true,
})) {
  console.log(run.created_at, run.error?.type, run.error?.message);
}
```

TypeScript names the resource `client.beta.deploymentRuns`, in camel case, while Python uses `client.beta.deployment_runs`.